Rangers at a wildlife reserve collected 1,800 trail-camera logs, and their agent launches a job that assigns a separate agent to each log. The job ends in an error instead of producing a species count. The reserve runs self-hosted Claude Managed Agents with `store.backend: memory`.

One likely cause is `workflows.max_agents_per_run` (`CMA_WORKFLOWS__MAX_AGENTS_PER_RUN`). It sets the total number of agents that one dynamic workflow run can start, and a run that requests more ends in an error. The default of `1000` is below the 1,800 agents that this job needs.

The ceiling depends on the store: `2000` with `memory` and `10000` with `store.backend: postgres`, and the minimum is `1`. A value of `2000` in the server's YAML settings file covers this season, while a run of 3,000 agents would need Postgres. On Docker Compose, apply the edit and confirm that the server shows `healthy`:

```bash
docker compose restart cma-server
docker compose ps cma-server
```